**Questions and answers on `build-mcp-app` widgets**

These answers cover the widget templates of the `build-mcp-app` skill, which belongs to the `mcp-server-dev` plugin in anthropics/claude-plugins-official and adds in-chat UI widgets to MCP servers.

*Why does no template load `@modelcontextprotocol/ext-apps` from a CDN?*
The widget's iframe has a CSP (Content Security Policy) that blocks CDN script imports. All the templates therefore inline the package's `App` class at build time.

*How does the inlined code become reachable from the widget script?*
The server locates the bundle with `require.resolve("@modelcontextprotocol/ext-apps/app-with-deps")`, where `require` is the result of `createRequire(import.meta.url)`. It matches the bundle's final export statement with the regex `/export\{([^}]+)\};?\s*$/` and replaces it with a `globalThis.ExtApps={...}` object. An entry of the form `local as exported` is turned into `exported:local`, and an entry with no `as` uses its one name on both sides of the colon. The rewritten string, `bundle`, is placed into the HTML with:

```typescript
.replace("/*__EXT_APPS_BUNDLE__*/", () => bundle);
```

*Should every confirmation use the confirm dialog widget?*
No. The skill's widget-templates reference recommends elicitation, a native form, for simple confirmation. The widget is meant for cases that call for custom styling or for more context than a native form can offer.

*What does the server call to feed the progress widget?*
Progress for a long-running job is emitted on the server side with `extra.sendNotification({ method: "notifications/progress", ... })`. The reference directs readers to `apps-sdk-messages.md` for more on that call.